**Reading a subsidiary's Plugin from headquarters**

Henrik works in central IT at a holding company whose subsidiaries each have their own linked Claude organization. He wants to see who was given a Plugin owned by someone at one subsidiary, using the key he already holds.

List Plugin Shares in the Claude Plugins API (Claude Enterprise only) supports this through the `organization_id` query parameter. It works for a `read:org_audit` or `read:compliance_org_data` key created for all of the parent organization's linked organizations. Such a key can read a child organization instead of the one it was created in:

```
GET /v1/organizations/plugins/{plugin_id}/shares?organization_id=<UUID or org_-prefixed ID>
```

A value in neither format returns 400. An organization that is not a child of the key's parent, or where the Plugins API is unavailable, returns 404. The `read:compliance_org_data` scope is accepted only while the Compliance API is enabled.